Platform availability for Claude Managed Agents memory stores, the feature that gives agents memory lasting across sessions, is beta in every place it is offered:

- Claude API
- Amazon Bedrock
- Claude Platform on AWS
- Claude Models on Google Cloud (Anthropic managed)

The third and fourth entries carry a restriction. On those two platforms, a session that runs on a self-hosted environment cannot use memory stores.